The IT lead at an architecture firm has four recurring chores: taking stock of which Claude extensions the firm has, shipping a revised one, deciding which revision staff actually run, and limiting a specialist extension to the people who should have it. He would like to do all four from the firm's own tooling.

Each chore matches a capability of the Plugins API, which is generally available to eligible Claude Enterprise organizations. An admin can list the plugins in the organization, publish new plugins and new versions, choose which version members get, and set who can use each plugin.

In practice, his inventory uses the listing capability and his update goes out as a published version. He then picks the version members receive and sets access on the specialist plugin so the intended group can use it.